A Claude Code user on the Anthropic API who enabled faster responses in an earlier interactive session will, by default, find them still enabled in a new session on a supported model. Someone who switched them on while using Opus 5.5 and later starts a session on Fable 5.2 won't see that carry over, since Fable 5.2 keeps the choice only when it was made while using Fable 5.2. This is the default persistence of fast mode, which `/fast` toggles.